**Putting Claude Tag for a Claude Enterprise organization under Terraform**

Managing Claude Tag in Slack as code takes a different credential from the Anthropic Terraform provider's other resources: an Enterprise Admin API key. It also takes separation, either a dedicated configuration or a dedicated provider block, pinned to the Claude Enterprise organization. Choosing the shared-configuration route adds a task. Every other provider block should name its own `profile`, because one that doesn't can end up using the Enterprise Admin API key found in `ANTHROPIC_API_KEY`. The beta resource types for this job match the pattern `anthropic_beta_claude_tag_*`.